# How to Adjust Claude Code from `-p` Mode, a Phone, or SSH

Three Claude Code commands have forms that suit work away from a local interactive terminal.

## Change a setting without the panel

On its own, `/config` (alias `/settings`) opens the Settings interface. Pass `key=value` pairs to set a value directly:

```
/config verbose=true
/config theme=dark
/config model=sonnet
```

Run `/config --help` to see the keys it accepts. The `key=value` form works in non-interactive mode (`-p`) and from the Claude mobile app via Remote Control. There is one limit: a setting that needs your confirmation in the panel, such as `autoContinueAtUsageLimit`, cannot be turned on this way. Open the panel with `/config` for those.

## Mark the session with a color

`/color` sets the prompt bar color for the current session:

```
/color cyan
```

The eight choices are `red`, `blue`, `green`, `yellow`, `purple`, `orange`, `pink`, and `cyan`. Running `/color default` resets the bar, and `/color` with no argument picks a random color. The command is available in `-p` mode as well. While Remote Control is connected, the color syncs to claude.ai/code.

## Save a response over SSH

`/copy` puts Claude's last response on the clipboard, and `/copy N` selects the Nth-latest response, so `/copy 2` is the second-to-last. To get a file instead:

1. Run `/copy` on a response that contains code blocks or blockquotes, which opens an interactive picker.
2. Select an individual block or the full response.
3. Press `w` to write the selection to a file, which is useful over SSH.